**"Couldn't reconnect to your Remote Control session"**

The full Claude Code message reads:

```text
Couldn't reconnect to your Remote Control session. Retry, or start a fresh session without --resume.
```

Resuming a conversation with `claude --resume` or `claude --continue` makes Claude Code reconnect to the Remote Control session recorded in it, meaning its link to claude.ai/code or the Claude mobile app. The message says this attempt failed for a reason that may be temporary, such as a network interruption or a server error. Claude Code therefore can't confirm whether the remote session still exists.